A trainee advisor sees that a client's account total is higher than the figure he remembers from spring. He hopes Claude can use today's number to tell him how the investments performed and whether the mix has shifted.

That inference is barred by the rules that Anthropic's Claude for Financial Advisors plugin sets for report-only portfolio systems, whose tools look up a current value and run reports but return no structured holdings. The rules state that a current value is not holdings, performance, allocation, drift, gains, fees or flows. None of those is ever inferred from a current value, and none is ever inferred from a report either. A report run returns the report itself, not data that Claude has read. Holdings have to come from the advisor, through an upload, an export or a paste.